Priya runs customer support for a regional furniture retailer. She wants to hear people who build phone agents talk about pairing live speech with a strong language model, but she can't attend anything at a fixed time because her shifts change every week.

An on-demand webinar on claude.com fits her schedule: "Voice and Intelligence: Building the Human Interface for Customer Experience." It is a conversation between Nikhil Gupta, CTO and Co-Founder of Vapi, and Marius Buleandra of Anthropic's Applied AI Team, who is also listed as a former YC founder. They discuss what happens when real-time voice meets frontier intelligence and the new opportunities this opens for every customer conversation.

Priya can find it at https://claude.com/resources/webinars/voice-and-intelligence-building-the-human-interface-for-customer-experience.